**Two ways to point Claude at the right domain file**

Claude can reach domain content in an Agent Skill by following a link to a whole reference file or by searching a file for one metric. A Skill that is organized by domain can support both from `SKILL.md`, which serves as its overview and navigation page. In Anthropic's BigQuery example, the links for finance, sales, product and marketing appear under "Available datasets", and grep commands like these appear under "Quick search".

```bash
grep -i "revenue" reference/finance.md
grep -i "pipeline" reference/sales.md
grep -i "api usage" reference/product.md
```